A signature on the Contributor License Agreement is requested from each person who contributes a pull request to the Anthropic DevRel team's playground, and working at Anthropic makes no difference to that request. The agreement's text lives in the file `CLA.md`. In anthropics/claude-code-playground, the check that looks at pull requests and asks for the signature is called the CLA Assistant workflow.